About 100 tokens of metadata is what loads first when Claude scans its available Skills (folders of instructions, scripts and resources) to match a task. That small amount is meant to tell Claude whether a given Skill applies. A Skill's full instructions, under 5k tokens, come in when they are needed, and any files or scripts bundled with it are loaded only as required. Anthropic's guide "Skills explained," dated March 5, 2026, calls this loading scheme progressive disclosure.